**Q: I'm new to Claude Managed Agents. Can my agent ask another model for a second opinion while it's in the middle of a task?**

It can, through an advisor. An advisor is a model that the session's primary thread can consult mid-turn for strategic guidance. The advisor has to be at least as capable as the agent's own model, so a less capable model doesn't qualify for the role.

To configure one, add an entry with this type to the agent's multiagent roster:

```json
{"type": "advisor"}
```

In that entry, name the `model` that should be consulted. Advisors for Claude Managed Agents sessions were introduced on August 7, 2026.